meeting-ai-setup is the skill in the Claude marketplace's Meeting.ai plugin that deals with getting connected. It applies in four situations: the user wants to connect Meeting.ai, the user is asked to sign in or authorize, the user sees an authentication error from a meeting-ai tool, or the user asks how to switch the workspace that the Meeting.ai connector uses.